**I'm reviewing the openshell-policy quickstart for our security team. What does it protect, and whom does it take on trust?**

The threat model of openshell-policy in anthropics/claude-quickstarts protects where a Claude Managed Agents session's tools can send and fetch data over the network. It names its trusted parties and the extent of each trust. The policy owner is trusted with what each kind of agent may ever reach. The operator and the agentpolicy account are trusted with everything on the sandbox host short of widening a ceiling, the upper limit on an agent kind's access. NVIDIA OpenShell is trusted to enforce the policy it is given and to log what it decided. The Managed Agents API is trusted to report a session's agent truthfully.